An approval rule, a system prompt instruction naming actions that need a human's sign-off, should be precise about those actions for Claude Fable 5.2. Anthropic tested one that included "sending messages to people outside this conversation" among the steps requiring approval. The tasks were simulated and had nobody available to approve. Under that rule, the model withheld about half of the routine requests it would send to colleagues and other teams. Developers who write such rules should name the particular actions they want double-checked.